An inventory-reconciliation app starts a "working" spinner the moment a job appears. Warehouse staff notice that it sometimes spins before any work has begun, and that some jobs turn out to be paused from the outset.

In Claude Managed Agents (beta), creation and start are separate events for sessions whose agent has dynamic workflows turned on. `workflow_run.created` says that a workflow run exists. `workflow_run.status_running` is sent when the run starts, which can be a while later, so the spinner belongs on that event, matched by its `workflow_run_id`.

The same event comes again when the run resumes after a pause at the budget, so the handler must accept repeats. Two cases need care. A resume after an interrupt might not send `workflow_run.status_running`. A run that is idle from the start might get `workflow_run.status_idle` first.